**If someone fat-fingers an API key ID in our reporting config, how will we find out?**

The beta Usage and Cost Analytics API won't tell you. An unknown API key ID or workspace ID matches nothing and raises no error, and a misspelled name in `models[]` behaves the same way. The legacy Usage and Cost API did return an error for an unknown API key or workspace ID, so a safeguard you may have leaned on is gone.

In a long filter list (each takes up to 100 values), one typo just makes the total smaller. Check IDs yourself against the List API Keys and List Workspaces endpoints or the Claude Console.